**So RAINN uses Claude now. I assume that means a chatbot screens survivors before they reach a person?**

No. RAINN, the Rape, Abuse & Incest National Network, adopted Claude across its operations under a guiding principle that AI's role is to connect survivors with human support faster, not to replace people. In Anthropic's customer Q&A, RAINN CTO William Bondurant addressed the chatbot idea directly: "We're not putting a bot up to triage people. Our mission is to put a survivor in contact with a trained human. Everything Claude does at RAINN is on the way to that connection, not in place of it." RAINN's engineers use Claude Code to build the infrastructure, and trained support specialists handle the conversations with survivors.